**Asking Claude to finish a reply that broke off (Python)**

When a streamed text reply stops partway, an app on Claude 4.6 or a later model can have the remainder written. It shows Claude the user's question and the text saved so far, each in a message with the `user` role, and streams what comes back. In the Anthropic Python SDK, the call that does this is another `client.messages.stream()`. Below, `question` is the original question, `saved` is the kept text, and `rest` accumulates the continuation. The approach works for text only.

```python
follow_up = f"Your previous response was interrupted and ended with {saved} Continue from where you left off."

with client.messages.stream(
    model="claude-opus-5-5",
    max_tokens=1024,
    messages=[
        {"role": "user", "content": question},
        {"role": "user", "content": follow_up},
    ],
) as stream:
    rest = ""
    for text in stream.text_stream:
        rest += text
        print(text, end="", flush=True)
```